**Q: Who counts as an active user in a project? And if someone uses it all week, are they counted seven times?**

They count once. In the Get Project Usage response (`GET /v1/organizations/analytics/projects`, Claude API beta, Claude Enterprise plan, `read:analytics` key), `distinct_user_count` is the number of distinct users with activity in the project on the requested day. In date-range mode, enabled by `starting_date`, it's recomputed as an exact distinct count over the window and is never a sum of per-day values.

A user has activity if they sent a message, or if a session or routine they started made a request to Claude. A failed or cancelled request counts only if its list price is above zero.